**One of our Owners may have had their claude.ai account taken over. Our research preview MCP tunnel shows a Beta token, and another Owner has already revoked the active Tunnels API keys. Are we finished?**

Not yet. In Claude Enterprise, revoking the keys is only the opening action for a research preview tunnel whose page shows a **Beta token** or says "Use connect tokens for this tunnel". If an Owner's account, a cluster, or a host could be exposed, you next carry out the response for a compromised MCP tunnel.

That compromise response has the check of each tunnel built in. One condition affects the check: for a tunnel on a release before 3.0.0, ask your Anthropic account team for it, and leave every certificate unrevoked until then.